Every time Devi restarts her notebook, her recipe-search prototype sends all of its text out to be converted into vectors again. She has taken to commenting out that cell by hand.

The Python class `SummaryIndexedVectorDB` from the Claude Cookbook guide to retrieval augmented generation (RAG, published July 2, 2024) makes the workaround unnecessary. Its `load_data` method runs two checks before doing any embedding work:

```python
if self.embeddings and self.metadata:
    print("Vector database is already loaded. Skipping data loading.")
    return
if os.path.exists(self.db_path):
    print("Loading vector database from disk.")
    self.load_db()
    return
```

When embeddings and metadata are in memory, it returns at once. When the saved pickle file exists at `self.db_path`, it restores from there. The data file is read, and Voyage AI called, only if neither is available. That also means an edited data file isn't read while the pickle file still exists.